A short Postgres outage, such as a database failover, does not have to take the Claude apps gateway's `/readyz` out of its ready state. Starting with Claude Code 2.1.282, the gateway has an option that lets `/readyz` stay ready through a brief interruption of that kind. Its name is `store.readiness_grace_seconds`.